**Q: Getting a 403 when detaching a Claude Tag Bundle. What are the possible causes the API reports?**

The beta Detach Bundle endpoint of the Claude API (`DELETE /v1/organizations/claude_tag/bundles/{bundle_id}/targets/{target_id}`) has four error codes of its own, and every one of them uses HTTP status 403:

- `api_key_scope_missing`
- `claude_tag_writes_not_enabled`
- `compliance_configuration_restricted`
- `organization_level_scoped_api_key_required`

Because the status is identical for all four, it cannot tell you which one occurred. Look at `error.details.error_code` in the response body to see the specific code. The endpoint can also return the Claude API's general HTTP errors, and a repeated detach returns 404.